**Worked example: retiring an internal ticketing tool from Claude Enterprise**

A company is shutting down its old ticketing system. Traces of it exist as a plugin, as a connector, and inside Bundles used by Claude Tag (Claude acting as a teammate in Slack; a Bundle is a named set of access that Claude can use in a channel or workspace). One script will clean up all three with an Enterprise Admin API key, whose scopes set what it may do on each API.

**The plugin.** The script first saves a copy of the plugin files, which `read:plugins` permits along with reading plugins and their settings. It then deletes the plugin with `write:plugins`. That scope can delete members' personal plugins too, so the script matches only the intended one. Uploading plugins and versions, choosing the version members are served, and changing installation settings come with the same scope.

**The connector.** In the beta Connectors API, `read:connectors` shows connectors, what each custom role allows on them, members' connector requests, and blocks. The script denies requests for the old tool and sets a block using `write:connector_requests`, which also approves requests and removes blocks.

**The Slack side.** With `write:claude_tag`, the script edits each affected Bundle's plugins, credentials, and domains, detaches a Bundle that is no longer needed, and removes the old support channel. Because that write scope does not cover read endpoints, `read:claude_tag` is added to find the Bundles.

```text
read:plugins
write:plugins
read:connectors
write:connector_requests
read:claude_tag
write:claude_tag
```

The list spans the Plugins, Connectors, and Claude Tag APIs, so the primary owner has to select these scopes.